**Thinking indicator per message, TypeScript Agent SDK: how do I know whose message Claude is thinking about before any reply text arrives?**

Read `user_message_uuid` on the `thinking_tokens` frames. On Agent SDK v0.3.260 or later, every `thinking_tokens` frame of a turn carries this field, which echoes the `uuid` of the message the turn is answering. That lets you attribute thinking progress to the message you sent without waiting for the turn's first reply.

Two conditions apply. You must have set the optional `uuid` field on the `SDKUserMessage` you sent, because Claude Code echoes only an ID that the message already has. The turn must also be answering a message of yours, since turns that answer none omit the field.